**Q: Got `SSE liveness timeout` in one Claude Code runner's log and `SSE connect failed (no response in 30s)` in another. Different problems?**

They call for the same checks. Both concern the event stream, the long-lived response over which Anthropic sends messages to a session in a self-hosted environment (public beta, Team and Enterprise plans):

```text
GET https://api.anthropic.com/v1/code/sessions/<session-id>/worker/events/stream
```

For either line, verify three things on the proxy between your runners and `api.anthropic.com`: it forwards that request, it passes the response's headers and data through as they arrive, and it doesn't drop the connection.

You find these lines by searching for `SDKStartup: SSE` on runners with Claude Code v2.1.287 or later at the default `--log-level info`; older runners log them later or not at all. If the proxy's log shows nothing wrong, report an issue.